Renzo, a data engineer, runs Claude Code in `bypassPermissions` mode, which skips ordinary permission prompts, so his long cleanup jobs don't stall. He still wants to be asked before Claude sends a note from his laptop to a session in the cloud or on his office workstation.

Claude Code's cross-session messaging has a setting for this. Claude sends text to other sessions with the `SendMessage` tool, and `isolatePeerMachines` requires explicit approval before that tool reaches a session beyond the current machine:

```json
{
  "isolatePeerMachines": true
}
```

With this in his settings, Claude Code asks Renzo for approval before the message leaves, even in `bypassPermissions` mode. The requirement covers sessions beyond this machine, meaning cloud sessions and Remote Control sessions on other machines.